**What the Campfire platform covers**

Campfire's accounting platform, which is powered by Claude, spans five areas according to Anthropic's case study on the company. These are invoicing, billing, revenue accounting, financial statements, and AI-powered conversational reporting. Campfire provides this modern accounting software to high-growth tech companies and uses Claude in it to automate complex accounting tasks.